`filesystem.denyRead` in Anthropic Sandbox Runtime (srt) is an array of paths that a sandboxed process may not read; leaving it empty grants full read access. Its companion `filesystem.allowRead` lists paths to re-allow inside denied regions, and it takes precedence over `denyRead`. On macOS, this configuration denies all of `/Users` while the current directory stays readable:

```json
{
  "filesystem": {
    "denyRead": ["/Users"],
    "allowRead": ["."]
  }
}
```